# Troubleshooting: no `auto mode server check` line in a self-hosted runner's log

**Applies to:** Claude Code self-hosted environments, which run cloud sessions on runners in your network and are in public beta on Team and Enterprise plans.

**Symptom:** You ran a test session to see whether auto mode's server-side classifier review reaches your runners. You searched the runner's stdout or `--log-file` file for `auto mode server check` and found nothing for the session. In the log, the session's ID is the one from its claude.ai/code URL with `session_` replaced by `cse_`.

**Meaning:** The test is inconclusive. A missing line is neither a pass nor a failure. The cause may lie in the session, your proxy or gateway, your wrapper script, or something the runner has warned about.

**Checks, in order:**

1. *Mode and version.* Verify that the session ran the test command in auto mode and on Claude Code v2.1.341 or later. The check needs that version on the runner too.
2. *A turn that failed early.* If the turn failed before the command ran, find out whether your proxy or gateway rejects model requests that ask for the review. A rejection can fail the turn and leave no warning in the runner's log, so a quiet log doesn't clear the proxy. If it does reject them, have it pass the review request and results through.
3. *The wrapper script.* If you use one, make sure it keeps file descriptor 3 attached.
4. *Warnings.* Look through the `[runner:warn]` lines written since the runner last started for `auto mode's server-side safety check` or `Claude Code started without`, and follow the advice they print.

**Still unexplained:** Report an issue and include the session's ID. The line's wording can change in any release.